`the run is past its --max-budget-usd limit` is a refusal reason that a Claude Code mod can receive in a `claude -p` run or an Agent SDK session. The limit is measured against the run's total cost so far, and that total keeps adding up when the run takes another prompt, so retrying the call returns the same reason. Start the run with a higher `--max-budget-usd`, or raise the Agent SDK's spend limit. If neither is possible, have the mod stop making the refused call.